To see how much of a model's output went to thinking, a Python Agent SDK application on version 0.2.150 or later can read a count from each `ModelUsage` entry in `ResultMessage.model_usage`. The count is part of `outputTokens`, so adding the two would count those tokens twice. Use `.get()` for it: the key is undeclared on the TypedDict and doesn't exist until a turn has run on a Claude Code version that records it. Its name is `thinkingTokens`.

```python
def thinking_share(message):  # message is a ResultMessage
    for name, entry in (message.model_usage or {}).items():
        print(name, entry.get("thinkingTokens"), "of", entry["outputTokens"])
```